`go get` and `cargo add` are the commands that bring Claude in Microsoft Foundry support into Go and Rust projects. Go fetches a Foundry package, whereas Rust enables the `foundry` feature and also adds `tokio`. Each language has one further command that applies only to Microsoft Entra ID authentication.

```bash
# Go
go get github.com/anthropics/anthropic-sdk-go/v2/foundry
go get github.com/Azure/azure-sdk-for-go/sdk/azidentity   # Entra ID

# Rust
cargo add anthropic --features foundry
cargo add tokio --features macros,rt-multi-thread
cargo add anyhow azure_core azure_identity   # Entra ID
```